A librarian is returning a borrowed handheld and wants the stock firmware's own start screen back instead of the custom menu. He hunts for a backup startup file to restore and finds none.

With the buddy bundle installed by the m5-onboard skill (cwc-makers plugin, Anthropic's claude-plugins-official repository), no backup exists because none was needed. The bundle ships only a `main.py` at `/flash/` and no replacement `boot.py`, so the stock `boot.py` of the UIFlow firmware is never touched and there is no `boot_uiflow.py` to restore. To revert, he removes the bundle's `main.py` from the device REPL, its interactive MicroPython prompt, and then resets:

```python
os.remove('/flash/main.py')
machine.reset()
```

UIFlow's stock launcher takes over on the next boot. To start completely fresh, firmware included, he re-runs the skill without `--apps`.